The Electron Meeting SDK troubleshooting notes in the Zoom plugin for Claude give a specific action for the conflicting Electron versions in the SDK package README, which mentions installing Electron `33.0.0` but also says the sample app currently does not support Electron 10 or above. Their instruction reads: "treat sample README version text as inconsistent and validate against official current compatibility guidance before rollout."